**Picking just the answer text out of Claude's stream events**

*First project with the Claude API. I'm looping over events in Python and I only care about the actual reply. I guessed the words were on the start event, but I can't find them there. Where are they?*

They come in the events that follow. With the Anthropic Python SDK, a text block is announced by a `content_block_start` event where `event.content_block.type` is `"text"`. The words then arrive in `content_block_delta` events where `event.delta.type` is `"text_delta"`, and each piece is in `event.delta.text`.

```python
with client.messages.stream(
    model="claude-opus-5-6",
    max_tokens=64000,
    messages=[{"role": "user", "content": "Explain recursion"}]
) as stream:
    for event in stream:
        if event.type == "content_block_start" and event.content_block.type == "text":
            print("\n[Response:]")
        elif event.type == "content_block_delta" and event.delta.type == "text_delta":
            print(event.delta.text, end="", flush=True)
```

Check `event.delta.type` first, since thinking deltas (`"thinking_delta"`) keep their content in `event.delta.thinking` instead.